During a code review, Amara, a backend lead at a travel startup, flagged a teammate's Kotlin server because it logged to the console's standard output. She remembered hearing that printing to stdout breaks Model Context Protocol (MCP) servers and asked him to rip the logging out.

Her teammate pointed out that their server is HTTP-based, and that matters. For an HTTP-based MCP server written in Kotlin, logging to standard output is fine, because it doesn't interfere with HTTP responses.

The rule Amara remembered belongs to STDIO-based MCP servers, which communicate over standard input and output. In those servers, writing to stdout, for example with `println()`, corrupts the JSON-RPC messages and breaks the server. So the check in review is the transport: stdout logging can stay in an HTTP-based Kotlin MCP server and must stay out of a STDIO-based one.